**Q: At month-end I reconcile token movements per wallet in TRES Finance. How do I find the rows that look off?**

Use the Asset Roll Forward report and filter Safety Check = False. Safety Check is a boolean column, and that filter is the discrepancy investigation method given in the catalog of the `tres-report-advisor` skill in the TRES Finance plugin for Claude Code. The report (API type `ASSET_ROLL_FORWARD`, category Reconciliation Reports) has two tabs, Overview and raw_data with 19 columns. Open Balance, Inflows, Outflows, Fees, Close Balance and Internal Transfers are all given in token units. Besides month-end reconciliation, it serves treasury reporting and auditor deliverables on asset movement.